**`client.beta.skills` and `client.beta.files` aligned with their non-beta counterparts**

`client.beta.skills` and `client.beta.files` stopped sending the `skills-2025-10-02` and `files-api-2025-04-14` beta headers in the Claude SDK releases of August 27, 2026. As a result, they began returning the same shapes as `client.skills` and `client.files`. The versions were Python 1.2.0, TypeScript 0.122.0, Go 1.68.0, Java 2.59.0, Ruby 1.67.0, and C# 12.44.0. One exception remains: a request that still includes those beta headers keeps receiving the beta shapes.